**All** is a setting of the **Workspace** dropdown on the Claude Console Members page (`platform.claude.com/settings/members`), and it widens the reach of **Remove member** to the entire organization. With a specific workspace chosen in that dropdown instead, the same command takes the person out of that workspace. In both cases **Remove member** sits in the three-dot **More actions** menu at the end of the member's row, and clicking **Remove** confirms it.